Fifteen minutes is the time available to trigger a token exchange from your workload and prove that a new federation setup for the Claude API works. If your deployment is not ready that soon, the issuer, service account, and rule remain in place, and the test can be rerun from the detail page of the federation rule. This listening period is the **Test the connection** step of the Connect workload wizard, which configures Workload Identity Federation in the Claude Console.